Even a Claude executor model that never seeks advice makes each request larger by about 1,000 prompt tokens once an advisor is attached. For an agent taking many turns with prompt caching on, those tokens are billed at the cache-read price from the second request onward. For a brief one-request task, such as answering a single question, they matter most. Tracking how often your executor consults on your own workload shows whether the spend is doing anything. The tokens are the definition of the advisor tool, a beta feature.